An escape-room booking system downloads a list of public keys and tries them one after another until a login token's signature passes. The loop also throws errors because the keys come in two different types.

No guessing is needed with signing in with Claude, which is in beta. The key set at `jwks_uri` (`https://identity.anthropic.com/users/jwks.json`) holds P-256 elliptic curve keys for ES256 and RSA keys for RS256, which explains the two types. Every key carries a `kid` and an `alg`.

The header of the ID token, the signed JWT that identifies the person, has the `kid` and `alg` of the key that signed it. The booking system reads those two values and uses them to select the key. It fetches keys from `jwks_uri` instead of hardcoding them, and accepts only the algorithm its app is set to, except during a switch.